A freelance developer maintains a reporting job for a marketing agency. To tell one client how much their project used, she fetches the whole organization's Claude API usage and throws away most of it in her own code.

The job calls the legacy `GET /v1/organizations/usage_report/messages` endpoint, which can narrow the report itself. Its optional array query parameters are `account_ids[]` (user account IDs), `api_key_ids[]`, `service_account_ids[]`, `workspace_ids[]`, `models[]`, `context_window[]`, `inference_geos[]`, `service_tiers[]` and `speeds[]`. Each restricts the returned usage to the values given.

For one workspace:

```bash
curl -G https://api.anthropic.com/v1/organizations/usage_report/messages \
    -H 'anthropic-version: 2026-10-21' \
    -H "Authorization: Bearer $ANTHROPIC_API_KEY" \
    -d 'starting_at=2025-08-01T00:00:00Z' \
    -d 'workspace_ids[]=wrkspc_01AbCdEfGhJkLmNpQrStUvWx'
```

A filter such as `models[]=claude-opus-5-5` works the same way for a model. If she writes a fresh integration, it should call `GET /v1/organizations/analytics/usage`.